**Comparing `/chat`, `/im` and `/contacts` paths in four Zoom Team Chat tags**

Not every endpoint of the Zoom Team Chat API begins with `/chat`. Four tags in team-chat.md, the inventory shipped with the Zoom plugin in anthropics/knowledge-work-plugins, show the variation. Paths follow the base URL `https://api.zoom.us/v2`.

| Tag | Operations | Path prefix |
|---|---|---|
| Chat Sessions | 2 | `/chat/users/{userId}` |
| Contacts | 3 | `/chat/users/me/contacts` and `/contacts` |
| IM Chat | 1 | `/im/users/me` |
| IM Groups | 8 | `/im/groups` |

Chat Sessions takes a `userId`. Its GET on `/chat/users/{userId}/sessions` is `getChatSessions`, which lists that user's chat sessions. Its PATCH on `/chat/users/{userId}/events` is `starUnstarChannelContact`, which stars or unstars a channel or contact user.

Contacts writes `me` where Chat Sessions has the parameter. `getUserContacts` (GET `/chat/users/me/contacts`) lists the user's contacts, and `getUserContact` (GET `/chat/users/me/contacts/{identifier}`) gets a contact's details. `searchCompanyContacts` searches company contacts at GET `/contacts`.

IM Chat also uses `me`. Its only operation, `sendimmessages`, sends IM messages with POST `/im/users/me/chat/messages`.

IM Groups has no user segment. `imGroups` and `imGroupCreate` list and create IM directory groups with GET and POST on `/im/groups`. `imGroup`, `imGroupUpdate` and `imGroupDelete` apply GET, PATCH and DELETE to `/im/groups/{groupId}`. `imGroupMembers` and `imGroupMembersCreate` list and add members with GET and POST on `/im/groups/{groupId}/members`, and `imGroupMembersDelete` sends DELETE to `/im/groups/{groupId}/members/{memberId}`.